A property-management firm's pipeline pushed an update to its tenant-letter plugin, got a `503`, and paused itself to wait for the automatic check of the files to finish. The check is still running and the new skills are unusable.

That pause is unnecessary. When Create a version in Claude Platform's Plugins API returns `error_code: "registration_pending"`, the version was stored, and its ID is in `details.plugin_version_id`. What did not finish is registering its skills with claude.ai. Send the same request again, first waiting for the time in `retry-after` if the response has that header.

Neither a content scan that reads `processing` nor `x-should-retry: false` on this first response blocks the resend. The resend stores one more identical version, normally served at once, so members can lose the plugin to content scanning. On success, continue with the version returned.